Marcus maintains an internal tool that sends requests to Claude, and a teammate has asked him what he tests the prompt against. So far his answer is a handful of requests he happens to type in. In prompt evaluation, the collection he lacks is called an evaluation dataset.

As the Claude Academy course "Claude with Google Cloud's Vertex AI" explains, an evaluation dataset holds the inputs that get fed into the prompt being tested, so that its performance can be checked. The dataset is separate from the prompt itself. In the course's example, each input is a description of a coding task, which gets inserted into the prompt template. Marcus should collect the kinds of inputs his tool receives and store them as a dataset for his prompt.